`IZoomVideoSDKVideoSource` is the Zoom Video SDK interface for a virtual video source. The Zoom plugin's Video SDK Linux guide shows `onInitialize` receiving an `IZoomVideoSDKVideoSender*` to store, a vector of `VideoSourceCapability` values and a suggested capability. `onStartSend()` and `onStopSend()` start and stop sending frames, `onPropertyChange` signals a resolution change, and `onUninitialized()` resets the stored sender to `nullptr`. The guide abbreviates the `onPropertyChange` parameters as `...`.

```cpp
class VirtualVideo : public IZoomVideoSDKVideoSource {
public:
    virtual void onInitialize(IZoomVideoSDKVideoSender* sender,
                             IVideoSDKVector<VideoSourceCapability>* caps,
                             VideoSourceCapability& suggest) override {
        video_sender_ = sender;  // Store for sending
    }

    virtual void onStartSend() override {
        // Start sending video frames
    }

    virtual void onStopSend() override { /* Stop sending */ }
    virtual void onPropertyChange(...) override { /* Resolution changed */ }
    virtual void onUninitialized() override { video_sender_ = nullptr; }

private:
    IZoomVideoSDKVideoSender* video_sender_ = nullptr;
};
```